**Q: Is there ready-made text from Anthropic that tells Claude when delegating to a subagent is worth it and when to just do the work?**

There is, intended for cases where you see excessive subagent use, as can happen with Claude Opus 4.6. Add this to your prompt:

```text
Use subagents when tasks can run in parallel, require isolated context, or involve
independent workstreams that don't need to share state. For simple tasks, sequential
operations, single-file edits, or tasks where you need to maintain context across steps,
work directly rather than delegating.
```

The first sentence gives three reasons to delegate: parallelism, isolated context, and independence. The second lists four situations in which Claude should act on its own: simple tasks, sequential operations, edits to one file, and work where context has to carry from step to step.